Whether a Claude Desktop desktop extension (a packaged local Model Context Protocol server) updates itself depends on how it reached the user. Automatic updates are the default for extensions that come from the official directory, where developers submit extensions to reach a wider audience. Manual installation of each updated file falls to users who received the extension straight from its developer. That second route, handing the .mcpb file to chosen users or teams, is private distribution.